Building a tool result that holds both text and JSON takes three steps in a Rust Model Context Protocol (MCP) server on `rmcp`: serialize the data with `serde_json::to_value`, wrap the text with `CallToolResult::success`, and assign the JSON to `structured_content`. The example weather server gathers those steps into its own function, `dual_channel_result`. The `get_alerts` tool finishes by calling it as `dual_channel_result(text, &alerts)`.

```rust
fn dual_channel_result(
    text: String,
    structured: impl Serialize,
) -> Result<CallToolResult, ErrorData> {
    let value = serde_json::to_value(structured).map_err(|e| {
        ErrorData::internal_error(format!("failed to serialize structured content: {e}"), None)
    })?;
    let mut result = CallToolResult::success(vec![ContentBlock::text(text)]);
    result.structured_content = Some(value);
    Ok(result)
}
```